**Settings tab: registering the authorization server's redirect URI**

The **Settings** tab of an OAuth app in the Claude Console is where a developer adds a redirect URI pointing to their authorization server, then clicks **Save changes**, to ready the app for sign-up with Claude from a connector (beta). Adding one is unnecessary when a registered URI already points there. Live apps call for care: a new redirect URI can trigger a review, and that review can limit sign-in to test users.